A test engineer at a property management company needs a realistic fixture for a mock server. The code under test requests a Verification Portal link for a landlord's user profile on Claude Platform on AWS, and he doesn't want to guess the shape of the success response.

The endpoint is Create Enrollment URL in the beta User Profiles API, `POST /v1/user_profiles/{user_profile_id}/enrollment_url`. A 200 response looks like this:

```json
{
  "expires_at": "2026-03-15T10:15:00Z",
  "type": "enrollment_url",
  "url": "https://platform.claude.com/user-profiles/enrollment/M3J0bGJxZ2ppMnptbnB1"
}
```

This body is a `BetaUserProfileEnrollmentURL` object. His tests can assert that `type` equals `enrollment_url`, that `expires_at` parses as an RFC 3339 date-time, and that `url` is the string handed to the end user. The link is valid until `expires_at`. For an integration on the Claude API, the code should create an action URL instead.